# How to delete a chat and the files Claude generated in it (Compliance API)

This procedure is for Claude Enterprise organizations. It needs a Compliance Access Key with `read:compliance_user_data` and `delete:compliance_user_data`.

Deleting a chat in the unified Claude experience usually takes the files that Claude gave the user along with it. Files shared with another chat or project in your organization are the exception, and anything Claude gave before October 8, 2026, can also survive any form of chat deletion. Once the chat is gone, no endpoint lists the leftover files by chat, so the order of steps matters.

1. **Collect file IDs while the chat exists.** Call Get chat messages. Record every `claude_file_` ID found in `generated_files`, and in `files` on assistant messages. These IDs are no longer returned after the chat is deleted. The result might not include every file that remains.
2. **Delete the chat.** Check that the response `type` is `claude_chat_deleted`.

```bash
curl --fail-with-body -sS -X DELETE \
  "https://api.anthropic.com/v1/compliance/apps/chats/claude_chat_01H5CWunD7RpVJ5bHa8RCkja" \
  -H "x-api-key: $ANTHROPIC_COMPLIANCE_ACCESS_KEY" \
  -H "anthropic-version: 2026-10-21"
```

3. **Pass each recorded ID to Delete file.** This step can come before or after step 2. Expect a 404 for any file that has already been deleted. Delete file does not spare a file because another chat or project uses it, so review shared files before sending their IDs.
4. **Handle code artifacts separately.** The chat delete does not remove code artifacts that Claude made in the chat, nor those a user made by sharing its content. Call Delete code artifact for them.